Developers who need a Zoom Contact Center app to hold on to unfinished work while an agent moves from one active engagement to another have a dedicated guide available. It ships with the partner-built Zoom plugin, a Claude plugin for planning, building and debugging Zoom integrations found in Anthropic's knowledge-work-plugins GitHub repository, and its title is "Contact Center App Lifecycle and Context Switching."